To produce an alert insight report or a user impact report from New Relic data, Claude has `generate_alert_insights_report` and `generate_user_impact_report`. Running a query in NRQL, the query language of New Relic, goes through `execute_nrql_query`, and a helper named `convert_time_period_to_epoch_ms` handles turning a time period into epoch milliseconds. These tools come with the read-only New Relic connector in the Claude marketplace.